A craft brewery's batch-log assistant carries one conversation from mash to bottling, and the developer wants the server to condense the early weeks when the app decides it is time. She asks which switch does that on the Claude API.

The feature is on-demand compaction, a beta named `compact-2026-09-04`. A request turns it on with one field:

```json
"compaction": {"type": "summarize"}
```

A successful response holds a signed `compaction` block, which stands in for the summarized messages at the front of the history.

The beta header for `compact-2026-09-04` belongs on the request that asks for the summary, and also on every later request that carries the block. Since the block stays first on all later requests, the brewery's ordinary questions about fermentation need the header from then on. Setting it only in the summarizing function would miss them.